**Claude Platform on AWS: who receives Claude Desktop conversations**

Claude Platform on AWS, when chosen as the inference provider for Claude Desktop on 3P (Claude Desktop configured for third-party inference), sends users' conversations to Anthropic, where Anthropic's Commercial Terms of Service govern them. It is billed through an AWS account, but AWS is not the sole data processor. Two kinds of organization use a different deployment. One that requires AWS to be the sole data processor deploys with Amazon Bedrock. One that purchases the Claude API directly from Anthropic deploys with the Claude API.